**Q: Smallest valid body for creating a Workspace through the Claude API?**

Only `name` is required. In the beta organization API, a Create Workspace request (`POST /v1/organizations/workspaces`) needs a `name` string that is between 1 and 255 characters long, so an empty string is not valid.

```json
{
  "name": "Mobile team"
}
```

The other six body parameters are all optional: `data_residency` for storage and inference geos, `display_color` for the color shown in the Anthropic Console, `external_key_id` for a customer-managed encryption key, `inference_data_privacy` for retained data and human review, `tags` for your own key-value labels, and `user_profile_id` for attaching a user profile. Add them only when you want to set those options.